You have ended a session's dynamic workflow runs (beta) on a self-hosted Claude Managed Agents server and want no new one to follow. The `end-run` command of `cma-server sched` can't give that assurance, since the session's agent remains able to launch a fresh run. Two steps close the gap, in this order: first save the files that you need, and then archive the session.